After years of Java, a developer writing a bike-share support tool in Go searches the Claude API Go SDK for a rate-limit exception and finds none. The Go SDK has one error type, `*anthropic.Error`, and code compares its fields instead of catching classes.

`errors.As(err, &apierr)` fills the variable and matches every error response. `StatusCode` then identifies the HTTP status. `ErrorCode()` identifies the error code, a value that names one specific cause of an error, and each code has its own constant.

```go
var apierr *anthropic.Error
if errors.As(err, &apierr) {
    if apierr.ErrorCode() == anthropic.ErrorCodeEnforcedSpendLimitReached {
        // monthly spend cap reached
    } else if apierr.StatusCode == http.StatusTooManyRequests {
        // any other 429
    }
}
```

A rate limit and the monthly spend cap both produce a 429. The Messages API adds the spend-cap code, while other APIs such as Claude Managed Agents don't.